The strategy chief of a regional grocery chain is asked at a board meeting whether the company is ahead of or behind its rivals on AI. Her internal numbers look good, but they say nothing about anyone else.

Benchmarking against industry standards is the advice in Step 3, "Scale impact," of Anthropic's Enterprise AI Transformation Guide. The aim is to understand where an organization's AI maturity ranks compared to the rest of its market. The guide offers three routes: partner with industry groups, consult analyst reports, or engage peer networks.

According to the guide, knowing that a company is outpacing competitors in adoption velocity or in return on investment (ROI) per use case validates its strategy and identifies areas needing acceleration. She could use any of the three routes to compare the chain on those two measures.